**`aai.realtime.createService` in the Zoom RTMS AssemblyAI example**

`aai.realtime.createService` builds the real-time transcriber in the AssemblyAI example of the Zoom plugin's RTMS skill (anthropics/knowledge-work-plugins). The `aai` object is an `AssemblyAI` instance from the `assemblyai` package, constructed with an `apiKey` read from the `ASSEMBLYAI_API_KEY` environment variable. The service is created with `sampleRate: 16000` and is then started with `transcriber.connect()`.

```javascript
import { AssemblyAI } from "assemblyai";
const aai = new AssemblyAI({ apiKey: process.env.ASSEMBLYAI_API_KEY });

const transcriber = aai.realtime.createService({
  sampleRate: 16000,
});
transcriber.connect();
```